# Design note: what to settle before submitting our plugin to Anthropic's directory

**Purpose.** We plan to list our Claude plugin through the developer portal at claude.ai/directory/manage. This note records three decisions so that whoever fills in the form has the answers ready.

**Repository visibility.** The GitHub repository stays private for now. The portal allows a plugin to be validated and submitted from a private repository. The requirement is that the repository be public before the listing goes live, so we schedule the visibility change ahead of that moment and not ahead of the submission.

**Listing text lives in the repository.** The **Listing details** step shows how the plugin appears in the directory, using values read from `plugin.json` and the README. If a field looks wrong before we submit, we edit one of those files in the repository and run the portal's **Validate** again. After the plugin is listed, its name and short description track whichever version is live, and a later change means editing `plugin.json` or the README and publishing a new version. We will review the wording in a pull request before starting the submission.

**Data handling answers.** The **Data handling** step requires an answer to each of these questions, and the plugin's maintainers will write ours from how the plugin actually behaves:

- Does the plugin read or store personal data?
- Does it send data to services beyond its declared connectors?
- How long does it retain data?
- Is it meant for people under 18?